**Five assumptions that don't hold on a self-hosted Claude Managed Agents server**

*"Agent identity stays off until I enable it."* Agent identity, the feature that issues signed agent tokens, has no on switch of its own. Adding any of its settings activates it, including a minor one such as `agent_identity.token_lifetime` or `agent_identity.jwks_uri`. The server then needs an `https://` URL in `agent_identity.issuer`, which tokens carry as `iss`, and exactly one location for the signing key.

*"Listing a new public key switches signing to it."* `agent_identity.published_key_files` adds extra PEM public keys to the key set for a rotation, and a listed key isn't used for signing just because it is listed. Your web host also sees nothing new until you give the list to `export-issuer` and publish its files again. Every URL that serves your keys needs the updated key set.

*"The actor claims show that a person agreed to this call."* The token of a tool call carries `actor_sub` and `actor_iss` by default. They describe the caller who created the session: that caller's subject, and the `issuer_url` of the `auth.issuers` entry used at sign-in. Neither means approval. Setting `agent_identity.actor.enabled` to `false` leaves both out.

*"My header list extends the default."* The egress gateway, through which sandboxes reach public hosts, puts a credential's value only in the request headers that `egress.swap_header_names` names. The default is `Authorization`, and a custom list overwrites it, so repeat `Authorization` among your own entries.

*"A higher limit admits bigger MCP results."* `mcp.max_result_bytes` defaults to `8388608`, or 8 MiB. Raising it doesn't help, because the server refuses any response over 8 MiB. You can lower it as far as `1024`. A session then keeps that many bytes of one tool result, and the server drops the rest.